**Comparing the Four Claude Workflows of Anthropic's Legal Team**

In December 2025, Anthropic described four repeatable workflows that its legal team had built with Claude over several months of experimentation. They differ in who starts the work, what Claude consults and what comes back.

**Marketing review.** Go-to-market employees paste content into the Marketing Material Self-Review Tool, which is pinned in Slack. Claude checks it using a skill, a file holding the legal team's historical guidance and review framework. Problems such as publicity rights concerns, overstated claims and statistical accuracy are rated low, medium or high risk, and fixes are suggested before a ticket reaches the legal queue.

**Contract redlining.** Here the reference material is the commercial playbook. Claude compares document versions in tools like Google Docs and Office 365, highlights changes and recommends playbook language. Team members also got it to comment inside Google Docs with suggested edits in real time. Associate General Counsel Mark Pike said the workflow saves hours of manual comparison.

**Outside business activity review.** An employee who wants to consult or join a nonprofit board completes the Outside Business Activity Request Form. Claude measures the submission against the conflict-of-interest (COI) policy framework, requests more information if needed, and sends lawyers a recommendation through Slack for approval.

**Privacy impact assessments (PIAs).** A lawyer can ask Claude to write a new PIA based on earlier ones. MCP (Model Context Protocol) servers connect Claude to a Google Drive folder of previous PIAs, and a Skill instructs it on format and concerns.

Marketing review and outside activity review begin with an employee's own submission. The PIA workflow begins with a lawyer's request and is the one of the four described as reaching its past examples through MCP.